**Pre-flight checks before I run our EFS detach script across a dozen workspaces? I'd like to avoid a pile of rejections.**

Look at your organization's policy first. The usual Admin API detach for Enterprise Frontier Safeguards (EFS, in beta) sets `safeguards_storage` to type `internal` and `human_review` to type `enabled`. Two policy rules conflict with that request: one that requires customer-owned storage, and one that requires Anthropic Human Review to be off.

Under either rule, Anthropic refuses the request with `workspace_policy_violation` for any workspace that keeps Sealed Safety Data. Resending the same request won't help while the rule stands. Change the policy, and only then run the script against your workspaces.